**Can I control how long Claude Code caches my main chat?**

*I'm new to Claude Code. Is there a setting for how long my conversation stays cached between messages?*

Yes, it's `promptCacheTtl`. It sets how long the prompt cache keeps the main conversation, and it takes one of two strings: `"5m"` for five minutes or `"1h"` for an hour. "Main conversation" covers interactive turns, `-p` turns and Agent SDK turns, along with the helpers Claude Code runs inline with them.

```json
{
  "promptCacheTtl": "1h"
}
```

The key works in any settings file: User (`~/.claude/settings.json`), Project (`.claude/settings.json`), Local (`.claude/settings.local.json`) or Managed, the one your organization deploys. You need Claude Code v2.1.242 or later. Keep in mind that at `"1h"` the API charges a higher rate for each cache write.